Seven tools for handling customer relationship management (CRM) objects from Claude come with one Claude marketplace listing. Four of their names begin with search, get, or list: `search_objects`, `get_object`, `list_object_types`, and `get_object_schema`. The remaining three begin with create, update, or delete: `create_object`, `update_object`, and `delete_object`. All of them belong to item, which also offers a separate tool called `ask_item_assistant`.